**Q: Our company reaches Claude through more than one cloud. Where can we turn on thinking progress updates, and is the setup different anywhere?**

**A:** The `thinking-display-updates-2026-08-18` beta, which makes Claude return progress updates as text in `thinking` blocks, is offered in beta on all of these:

- Claude API
- Amazon Bedrock
- Amazon Bedrock (bedrock-runtime)
- Claude Platform on AWS
- Claude Models on Google Cloud (Anthropic managed)
- Claude Models on Google Cloud (Google managed)
- Microsoft Foundry

One platform comes with a specific instruction. On Amazon Bedrock's bedrock-runtime, the beta name travels in the request body, inside the `anthropic_beta` array:

```json
"anthropic_beta": ["thinking-display-updates-2026-08-18"]
```